**Q: No pilot planned, no review pending. Most of our staff do general office work and a couple of teams write code. Simplest sensible way to hand out Claude Enterprise access?**

Use the pattern called "broad first, specialized where needed." Every group receives the general-purpose surfaces, meaning the places to use Claude that suit most kinds of work, and the specialized surfaces go only to groups whose daily tasks call for them. In Claude Academy's example organization, Pluto, that looks like Claude chat and Claude Cowork for every group, with Claude Code going to Engineering and Platform. The pattern fits when two conditions hold: nothing in your rollout objective requires holding a surface back, and only some groups need the specialized surfaces.